**Tracking a workflow run's progress in Claude Managed Agents: is the session-level stream enough, or must I subscribe to every thread the run creates?**

For progress tracking, the primary stream at `/v1/sessions/{session_id}/events/stream` has what you need. In Claude Managed Agents (beta), it carries the run's `workflow_run.*` events plus lifecycle events for each run thread. Those are `session.thread_created`, which includes the run's `workflow_run_id`, along with `session.thread_status_running`, `session.thread_status_idle` and `session.thread_status_terminated`.

Tool calls in a run thread that need your client are cross-posted to the primary stream by the server, as for any child thread, so you'll see those requests there too.

One thing stays behind: a run thread's prompt, an `agent.thread_message_received` event, appears only on that thread's own stream.